### My tool reads Compliance API content today. What changes if it also has to delete?

*The current Compliance Access Key was created with `read:compliance_user_data` only.*

Deletes have their own scope, `delete:compliance_user_data`. The read scope you have grants access to content endpoints such as chats, files and projects, and deleting through the Compliance API requires the delete scope in addition to it. Ask the primary owner or an organization owner to create a Compliance Access Key in claude.ai with both:

```
read:compliance_user_data
delete:compliance_user_data
```

An Admin API key from Claude Console is no substitute, because content endpoints require scopes that only a Compliance Access Key carries. A standalone Claude Console organization, one without a parent organization, can't create that key and has no access to the content endpoints.